Because it regards the mapping from AI systems to EU AI Act articles as complex and changing, one legal skill declines to produce obligations from a fixed table. Obligations are instead worked out in conversation, with Claude flagging the points where the lawyer needs to verify the article mapping. The offer to do this walk-through comes after every write to the inventory. This design belongs to ai-inventory, the per-system inventory skill in the ai-governance-legal plugin of Anthropic's claude-for-legal GitHub repository.